# Two Things Named `source` in `anthropic_beta_skills`

The `anthropic_beta_skills` data source of the Anthropic Terraform provider (`anthropics/anthropic`, in public beta) uses the name `source` twice, once as an input and once in its results. The two differ in role, type and documented values.

| | `source` argument | `source` on each item |
|---|---|---|
| Role | Optional filter you set | Read-only description of a skill's origin |
| Shape | String | Nested object with a `type` string |
| Documented values | `"custom"`, `"anthropic"` | `"custom"`, `"anthropic"`, `"anthropic_example"`, `"plugin"` |

## The argument

When provided, the argument limits which skills are returned. Passing `"custom"` yields user-created skills only, and passing `"anthropic"` yields Anthropic-created skills only.

## The attribute

Each skill in the `items` list carries `source` alongside five other read-only attributes: `id`, `display_name`, `latest_version_id`, and the ISO 8601 timestamps `created_at` and `updated_at`, which mark creation and the most recent update. The origin sits one level down, in `source.type`, and takes one of four values:

- `"custom"` marks a Skill that the platform user authored, private to their workspace.
- `"anthropic"` marks a Skill that Anthropic published, which is shared and read-only.
- `"anthropic_example"` marks a sample Skill published by Anthropic.
- `"plugin"` marks a Skill resolved from an installed plugin.

The difference in shape shows up in code. The filter is assigned a plain string, while the result is read through `.type`:

```hcl
data "anthropic_beta_skills" "published" {
  source = "anthropic"
}

output "origins" {
  value = [for s in data.anthropic_beta_skills.published.items : s.source.type]
}
```